PgUp and PgDn scroll the transcript in the terminal view of `ant beta:sessions connect`, the command in Anthropic's `ant` CLI that attaches to an existing Claude Managed Agents session and follows it live. Scrolling up has a side effect: the view stops following new activity. It stays paused until End is pressed, which resumes following.